Priya drew her architecture sketch with two boxes: her desktop assistant and the remote tool server it calls. When she tried to mark where logins and tokens come from, neither box seemed right.

The example authorization discovery flow in the Model Context Protocol (MCP) specification, version 2026-07-28, needs a third box. Its participants are the MCP client, which is Priya's assistant; the MCP server, which plays the OAuth role of resource server; and the authorization server, which is shown as its own participant and hands out access tokens. The client talks to both of the others. It asks the MCP server for metadata that says where the authorization server is, gets a token from the authorization server, and then presents that token to the MCP server. Priya should draw arrows from her client to each server.